# Design note: growing a Claude Agent SDK tool server

Custom tools in the Claude Agent SDK live in an in-process MCP server, one that runs inside the application. Adding tools to it raises three questions.

**Where do new tools go?** They go in the server's `tools` array, and the server holds as many as that array lists. With two tools already defined through `@tool` (Python) or `tool()` (TypeScript), the server looks like this:

```python
weather_server = create_sdk_mcp_server(
    name="weather",
    version="1.0.0",
    tools=[get_temperature, get_precipitation_chance],
)
```

```typescript
const weatherServer = createSdkMcpServer({
  name: "weather",
  version: "1.0.0",
  tools: [getTemperature, getPrecipitationChance]
});
```

**How are they pre-approved?** `allowedTools` accepts individual names, such as `mcp__weather__get_temperature` and `mcp__weather__get_precipitation_chance` for a server registered under the key `weather`. The alternative is the wildcard `mcp__weather__*`, which covers every tool the server exposes.

**What do they cost in context?** Tool search, the feature that loads tools on demand, is enabled by default and defers SDK MCP tools. Claude gets a compact list of tool names and loads a full schema when it needs one. If tool search is disabled, each tool in the array takes up context window space on every turn.

Deferral can be overridden in the TypeScript SDK. Setting `alwaysLoad: true` keeps a tool's full schema in the initial prompt, and it can be passed in the `extras` argument of `tool()` or in the options of `createSdkMcpServer()`:

```typescript
const weatherServer = createSdkMcpServer({
  name: "weather",
  version: "1.0.0",
  tools: [getTemperature, getPrecipitationChance],
  alwaysLoad: true
});
```